**Q: Which charts go in the growth part of an initiation report built from Anthropic's equity research template?**

Four of them. The template is `report-template.md`, part of the initiating-coverage skill in the equity-research plugin of Anthropic's anthropics/financial-services GitHub repository. It reserves pages 18-20 for Growth Outlook and assigns these charts, numbered 15 through 18 in its running list:

- A revenue bridge showing the drivers, drawn as a waterfall.
- Market share evolution, drawn as a line chart.
- A product roadmap, drawn as a timeline.
- Geographic expansion, drawn as a map with a timeline.

Each chart has its own format, so these three pages carry a waterfall, a line chart, a timeline and a map.